`usage.iterations` can hold three entries when an executor model consults the Claude API's beta advisor tool once: executor, advisor, executor. An abridged example, with cache fields omitted:

```json
"iterations": [
  {"type": "message", "input_tokens": 412, "output_tokens": 89},
  {"type": "advisor_message", "model": "claude-opus-5-6", "input_tokens": 823, "output_tokens": 1612},
  {"type": "message", "input_tokens": 1348, "output_tokens": 442}
]
```

Top-level `usage` adds only the two `message` entries. Here that gives `input_tokens` of 1760 (412 + 1348) and `output_tokens` of 531 (89 + 442), with the advisor model's tokens excluded.